**A `KeyError` on `x` in click code**

Python click code that always reads `x` and `y` fails on an input like the one below, which has no coordinates. Claude's browser use tool (`browser_toolset_20260801`) can identify what to click either by a position in the viewport or by a reference to an element that `read_page` or `find` labeled earlier. Code that always reads `ref` has the mirror problem. Branch on the form of the `target` parameter before clicking.

```json
{ "target": { "type": "ref", "ref": "ref_3" } }
```